**Claude Opus 5.6: notes after tool results**

Claude Opus 5.6 might ignore a decision or handoff note that is placed after tool results in a Claude API conversation without any introduction. To avoid this, start the note with a line that introduces it, and put the decision or handoff text after that line. The guidance is specific to Claude Opus 5.6 and to notes in that position.